**Q: I figured `read:compliance_user_data` unlocked everything in the Compliance API, but I can't list roles or groups. Is there another scope?**

Yes, `read:compliance_org_data`. The Compliance API divides its endpoint families between scopes, and this one covers organizations, roles, groups, and effective organization settings. It is carried by a Compliance Access Key created in claude.ai, so a Console Admin API key from Claude Console can't supply it and returns a 403 on these endpoints. One boundary is easy to trip over: groups fall under `read:compliance_org_data`, while group members fall under `read:compliance_user_data`. An integration that reads both groups and their members therefore needs both scopes.